**Giving one agent session several GitHub codebases**

An agent in Claude Managed Agents (beta) can have more than one GitHub repository in its sandbox during a single session. Every repository is described separately, with its own address, clone directory and GitHub token, set through `url`, `mount_path` and `authorization_token`. These descriptions are `github_repository` entries, and you add one per repository to the `resources` array at session creation. In the C# and Go SDKs, that array is named `Resources`.